`Content-Type` on the uploaded file part of a Claude Files API upload is optional in the current API, which detects the type when you leave it out. It is required on requests that send the `files-api-2025-04-14` beta header. The same header controls `expires_at` on file objects: beta responses omit the field, while responses without the header always include it, using `null` for a file that has no expiration.